A brand protection manager at a cookware company spots a copycat of a pan handle whose shape is patented. He wants to know what a first look will cover and who should take it further.

In Anthropic's claude-for-legal repository, the ip-legal plugin's infringement-triage skill has Claude walk the features and flag which look functional, and therefore unprotected, versus ornamental. It raises the 35 U.S.C. §289 damages flag: design patent damages are the infringer's total profits on the "article of manufacture," specialist work the skill says not to compute. It also cross-flags trade dress under Lanham Act §43(a) as a parallel track.

Anything beyond first-pass triage is routed to a design patent specialist, because design patent litigation is a subspecialty; the skill suggests starting with the IP litigation outside counsel in the practice profile. The skill flags issues and does not assess infringement.